A design reviewer at an agency can tell at a glance that a junior's mockup was machine-generated, but he needs concrete items to put into Claude's instructions. Anthropic published such a list inside its `<frontend_aesthetics>` prompt, in the November 12, 2025 article "Improving frontend design through Skills":

```
Avoid generic AI-generated aesthetics:
- Overused font families (Inter, Roboto, Arial, system fonts)
- Clichéd color schemes (particularly purple gradients on white backgrounds)
- Predictable layouts and component patterns
- Cookie-cutter design that lacks context-specific character
```

The four entries cover fonts, color schemes, layouts and component patterns, and designs with no character tied to their context. Anthropic attributes these habits to distributional convergence: safe design choices dominate web training data, so an unguided model samples from that high-probability center. The article warns that the generic look undermines brand identity and makes AI-generated interfaces recognizable and dismissible.